A regional library system labels its Claude projects by branch. The developer wants a table with one line per branch, but she has only ever fetched one branch at a time, changing the name and repeating the call.

Grouping by project tag in the Usage and Cost Analytics API replaces the repeated calls. The feature is in beta under the header `analytics-usage-cost-2026-08-24`. With a tag key of `branch`, she sends:

```
group_by[]=tags.claude_project[branch]
```

The response has one row for each value of the tag. Any organization puts its own key in the brackets and keeps `claude_project` as written.

Her earlier calls used the filter form, `tags[claude_project][branch][]=Eastside`, which can't be pasted in as a group-by value. A group-by value starts with `tags.`, and a filter starts with `tags[`. Grouping has its own limits on date range and number of tags, and a request that breaks one returns a `400` error.